**Our repo has automatic reviews on. I pushed to my pull request and Claude didn't review it again. Is something broken?**

Not necessarily. With Code Review (Team and Enterprise plans, GitHub repositories), a repository set to review automatically can start a review when a pull request is opened or pushed to, but there are exceptions. Draft pull requests and pull requests from forks don't start one this way. In addition, after some pushes Code Review keeps the earlier result and doesn't run a new review. Check first whether the pull request is a draft or comes from a fork, and remember that an Owner can change each repository's setting for when reviews run.